The cold-start interview of the ip-legal plugin, in Anthropic's claude-for-legal repository, opens by telling the user that it takes about ten to fifteen minutes. The opening describes two stages. First come questions, asked in batches. Then the user is asked to point to practice documents they already have: a portfolio list, brand guidelines, a cease-and-desist (C&D) template and an open source software (OSS) policy. The plugin extracts positions from those documents instead of making the user re-type them.